**Q: I manage our Google Workspace domain. Can I push the Claude sidebar to one department so nobody has to install it?**

Yes, provided you are a super administrator. To deploy Claude for Google Workspace (beta; Pro, Max, Ultra, Team, and Enterprise plans):

1. Open the Claude listing in the Google Workspace Marketplace while signed in as a super admin.
2. Click "Admin install," then "Continue."
3. Choose "Everyone at your organization" or "Certain groups or organizational units." For one department, take the second option and pick who gets Claude.
4. Review the data access and terms, tick the agreement box, and click "Finish."

Ask users to reload any open Docs, Sheets, or Slides files. Claude then appears under Extensions, with no install of their own.